**Q: Two endpoints missing the same check: always one bug for dedup purposes, surely?**

Not always. Under the deduplication rules in Anthropic's guide "Using LLMs to secure source code," a missing global protection (like an auth check) reported per endpoint counts as a duplicate, but the same missing check on two endpoints is distinct when each requires its own fix.

The other duplicates are the same root cause worded differently, the same vulnerability reported at multiple call sites, and a cause and its consequence flagged in the same path. The other distinct cases are different vulnerability classes in the same file, different variables reaching different sinks (the points where input ends up being used), and two independent bugs inside one helper.